Priyanka maintains the dependency inventory for a logistics company whose backend is written in Java. While filling in her spreadsheet, she reached a line for anthropic-java-aws at version 0.3.0 and could not decide where to look up what that number meant or what had changed in it.

The anthropic-java-aws module lives inside the Anthropic Java SDK repository, anthropics/anthropic-sdk-java, and it keeps a changelog of its own with its own version numbers. The number 0.3.0 is therefore a version of that module. Priyanka should read the module's changelog, where the entries include 0.2.0, dated 2026-04-09, and 0.3.0, dated 2026-05-11. In her inventory she can give anthropic-java-aws a separate row, record 0.3.0 against it, and note anthropics/anthropic-sdk-java as the repository it comes from.